**Moving an app's Claude costs to the people who use it**

A writing tool built on the Claude API can have a customer's own Claude organization pay for the usage in the app, provided that organization pays Anthropic directly for API usage. The customer links their organization first. The app then names the payer with `billing_policy` on every request to `/v1/chat/completions` or `/v1/messages`. This capability launched on November 17, 2026 under the beta header `user-profiles-billing-2026-10-01`, and it is called Linked billing.